A chess tutoring app built on the Claude API needs answers that sound and behave like coaching. A line such as "You are a patient chess tutor for beginners." narrows tone and behavior toward that purpose, and one sentence of this kind already has an effect on current Claude models (Claude 4.6 and later models and Claude Haiku 4.5 among them). The line belongs in the system prompt. Setting it there is what giving Claude a role means.